**What did Rogo build agents for, and does the webinar with Anthropic get into what to watch out for?**

Rogo built agents for earnings season and for manual finance workflows. The on-demand webinar "Building Long-Running Agents for Finance with Rogo and Claude" covers how Rogo did it, and the listed topics include lessons and pitfalls. Beyond Rogo's own experience, the Anthropic and Rogo session looks at what recent Claude models make possible. For teams thinking about adoption, it also takes up how to approach trust, security and rollout, and where to start. Strib Walker, Rogo's Head of Product, is a featured speaker together with Nathan Wu of Applied AI at Anthropic.